**Q: I've built models for years, and I sometimes type a number straight into a calc sheet when it's only used once. I take it xlsx-author permits that for one-off values?**

It does not. The xlsx-author skill in Anthropic's financial-services repository (earnings-reviewer plugin) states the rule as "No hardcodes in calc cells" and lists no exception for values used once. A hardcode is a number typed directly into a cell instead of being calculated. Under the skill, every calculation cell is a formula and every input lives on an Inputs tab. Its `openpyxl` example follows the rule:

```python
ws["B2"] = "Revenue"; ws["C2"] = 1_250_000_000
calc["C5"] = "=Inputs!C2*(1+Inputs!C3)"
```

The revenue figure sits on the Inputs sheet (`ws`), and the DCF sheet (`calc`) reaches it by reference.